The `/analyze-option-vol` command in the LSEG Financial Analytics Plugin extracts three things from the volatility surface it generates in step 2 of its workflow. The first is ATM (at-the-money) vol at each tenor, a tenor being a time to expiry. The second is the 25-delta risk reversal, and the third is the 25-delta butterfly. The extraction follows a call to `equity_vol_surface` or `fx_vol_surface`, depending on the underlying.